Customers of a resume-polishing service can choose their own backup model from a dropdown. When the primary model, `claude-mythos-5-1`, refuses a request, the service resends it to whichever model the customer picked, and only some of those retries are credited.

Fallback credit, a Claude Platform beta enabled with `fallback-credit-2026-07-01`, allows `model` to change on the retry, but not to any model whatsoever. The target has to be a permitted fallback model for that refusal. Otherwise the `reason` in `usage.fallback_credit` is `invalid_target_model`. In `best_effort` mode such a retry is served at the normal price, and in `strict` mode the failed check is a 400 error with nothing billed.

Redemption is still possible: send the retry with the same `fallback_credit_token` to a permitted model before 5 minutes have passed since the refusal.